**Seeing spoken words show up as the user talks**

A person speaking a prompt to Claude in desktop Excel, PowerPoint, Word, or Outlook can watch the words fill the composer, where the prompt is written, as they are said. The text arrives live instead of all at once at the end. This real-time display is how dictation works in Claude for M365, a feature limited to desktop Office applications and to organizations with direct Claude authentication.